Slow queries, indexes and schema design are three of the database subjects that one Claude marketplace plugin addresses through its skills. The other three are getting connected, performing a health check on a database, and moving to Postgres. Per its listing, the plugin whose skills span these six areas is Supersql.